**Customer changes outside the reach of `user_profile.program_status_updated`**

`user_profile.program_status_updated` covers many Enterprise Frontier Safeguards (EFS) changes on Claude Platform, but three kinds of change to a customer never trigger this webhook event. The first is a move to `pending` caused by the platform marking the customer. The second is a decline of a user profile that has no EFS approval. The third is deletion of the user profile. A platform that offers EFS to its customers needs a scheduled check to pick these up, since waiting on the webhook endpoint reveals none of them.